Autocomplete offers nothing when a Java developer at a bike-rental company types `retired_buckets`. She is building a weekly report on which old storage her Claude-based support assistant must still keep in Google Cloud, and she copied the field name from a raw API response.

The data comes from the data controls API (beta, on the Claude API), which manages a project's keys and buckets for Enterprise Frontier Safeguards (EFS), a beta feature that stores encrypted copies of covered prompts and responses. The Java SDK spells these fields in camelCase, and the PHP SDK does the same:

| API field | Java and PHP SDKs |
|---|---|
| `retired_keys` | `retiredKeys` |
| `retired_buckets` | `retiredBuckets` |
| `expires_at` | `expiresAt` |

Her report reads `retiredBuckets` and `retiredKeys`, then shows `expiresAt` as the time until which each one must be kept working. A resource joins those lists only after EFS stops using it for new data.